The maintainer of an open-source translation tool is tidying the settings that let her GitHub Actions jobs reach Claude. They already restrict access to the main branch, so the extra condition about what triggered the job looks redundant to her.

That condition should stay. In a workload identity federation rule, which the Admin API uses to match GitHub tokens to a service account, `ref` alone is too loose because outsiders can start some other events on main. Keeping `event_name` limits the match to pushes. The `match` argument for `client.beta.organization.federation.rules.create` in the Python SDK is:

```python
match={"audience": "https://api.anthropic.com",
       "claims": {"repository_id": "<repo-id>", "repository_owner_id": "<owner-id>",
                  "ref": "refs/heads/main", "event_name": "push"}}
```

Even with both claims, any job started by a push to main matches the rule, so she has to protect the main branch. The call needs an SDK release from August 26, 2026 on and an `org:admin` OAuth token.